*Warner v. Gilbarco* (E.D. Mich.), *Morgan v. V2X* (D. Colo.), *Tate Group Automotive v. Legacy Automotive Capital* (Tex. Bus. Ct.), and *Assini v. Hayward* (N.Y. Sup. Ct.) each held that AI-assisted litigation preparation is protected work product, according to Anthropic's June 2026 guidance on Claude for legal work. Each also held that disclosing inputs to an AI tool does not, by itself, waive that protection. None is an appellate decision, and courts in other jurisdictions may see the question differently. Anthropic encourages anyone making deployment decisions to discuss them with their own counsel.